`send()`, in the hand-written Python pattern for message threads (beta, the Claude Messages API's short-lived stored conversations), may issue up to three kinds of request for one turn. Its skeleton:

```python
reply = None
if threaded and previous_id is not None:
    ...  # continue request: new messages only
if reply is None and threaded:
    ...  # create request: full conversation
if reply is None:
    ...  # plain request without thread
```

`threaded` says whether the conversation may use a thread, and `previous_id` holds the last response id. The create step serves both the first turn and a replay of a lost thread. A later step is skipped as soon as `reply` has a value.